`session.id`, `ccr.session.id`, and `organization.id` are among the standard attributes that Claude Code attaches by default to OpenTelemetry metrics and events from a cloud session. With them, an administrator can filter exported data by session or by organization with no extra configuration. The two session attributes are controlled by `OTEL_METRICS_INCLUDE_SESSION_ID`, which defaults to true, and `organization.id` is included whenever it is available.